An advisor preparing for a client review needs planning topics to raise, an agenda, talking points with likely questions, and a draft list of follow-ups. In Claude for Financial Advisors, Anthropic's plugin for Claude Cowork, those needs are covered by sections 5 through 8 of the prep document: Planning Opportunities, Proposed Agenda, Talking Points & Anticipated Questions, and Action Items. They close out the layout used by the `/pre-meeting` skill, which is stored at `skills/pre-meeting/templates/pre-meeting-template.md`.